Oleg runs infrastructure for a small robotics startup. Before he lets the team install a Claude Code plugin that formats build logs, he wants three answers: can it touch files, can it go online, and can it launch programs?

The plugin is a mod, so its code runs inside Claude Code as the user, without a sandbox. Oleg runs `claude plugin validate` on its directory, using Claude Code v2.1.323 or later, and reads each `calls:` line, which lists the mods API methods the code uses.

`$.fs.read` and `$.fs.write` mean the mod reads or writes files anywhere the user can. `$.http.fetch` means it makes network requests. `$.process.run`, `$.process.spawn`, and `$.process.open` mean it starts programs as the user. If a mod calls `$.process.open`, the `calls:` line also lists `$.process.spawn`, so seeing both names together can come from that one call.